June 2026 is the knowledge cutoff, the point up to which training data runs, for two versions of Claude Fable: 5.1 and 5.2. A person comparing them on how recent their training data is will find the same date for each. Claude Fable 5, by contrast, was trained on data up until January 2026. Questions about events after June 2026 may get inaccurate information from Claude Fable 5.1 or Claude Fable 5.2.